An identity engineer named Priyanka has been told that her university is adopting Claude next term. She wants people to sign in with their campus credentials, and she does not know what to read before touching any settings.

Administrators should review three Claude Help Center articles before setting up a Claude for Education account:

- "Important considerations before enabling single sign-on (SSO) and JIT/SCIM provisioning"
- "Set up single sign-on (SSO)"
- "Set up JIT or SCIM provisioning"

SSO is the campus-credential login that Priyanka wants, and JIT and SCIM are the two user-provisioning options. The considerations article matters because enforcing SSO affects people who already have Free, Pro, or Team accounts under a university email. Those who are not added to the SSO application lose access to their accounts if "Enforce SSO for Claude.ai" is enabled.